**When the draft total doesn't match the export**

A mismatch between the total in Claude's variance commentary and the total in the export calls for one question: which rows did Claude add up? This comparison is the first check, done ahead of reading any explanation. Individual figures come next, each held against its cited row, and the explanations come last, each held against the known reason. Report mistakes in the chat that produced the draft so Claude can fix them. Sign-off rests with the user and a reviewer like the controller, and the checks precede any use or sharing.